Typing a labor rate into a skill other than onboarding does not change that run's pricing: the figure is left unused and unrepeated, and the user is offered an update through onboarding step 10. At step 10 itself the rate appears a single time, in the approval draft the plant reviews, and is not shown again in the conversation. Unlike credentials, rates are requested openly during setup. These two behaviours make up the rule titled "Never repeat what was typed" in `shared/secret-config.md` of the Claude for Manufacturing plugin.